**Keeping formatting consistent when Claude Code edits files**

To have Prettier format each file that Claude edits, with no manual step, use a Claude Code hook (a shell command run at a lifecycle event). The event is `PostToolUse`, and `Edit|Write` restricts it to the file-editing tools. The command depends on `jq` to read `.tool_input.file_path`; macOS users get it with `brew install jq`, Debian and Ubuntu users with `apt-get install jq`. This block goes in the project root's `.claude/settings.json`:

```json
{"hooks": {"PostToolUse": [{"matcher": "Edit|Write", "hooks": [{"type": "command", "command": "f=$(jq -r '.tool_input.file_path') && npx prettier --write --ignore-unknown \"$f\""}]}]}}
```